**How to keep Claude Cowork from staying generic: advice from HubSpot product leaders**

Claude Cowork is Anthropic's product that gives Claude access to local files so it can complete knowledge-work tasks autonomously. Daniel Jacobson, Director of Product Management for Developer Products at HubSpot, credited three practices for making it work for the team. Kolin Koehl, Sr. Director of Product Management and GM of Service Hub, offered one more.

1. **Build skills, not prompts.** Jacobson wrote a memo-writer skill, which captures Jacobson's voice and decision frameworks so they need not be re-prompted each time. The first memo Jacobson asked Claude for came out generic; the hundredth, written with that skill, was 70% there. Jacobson's summary: "Skills compound. Prompts don't."

2. **Connect everything.** Wire up connectors, the links between Claude and other tools, before spending time on prompting. Jacobson argued that the leverage is not the model itself but the model with access to Slack, transcripts, Calendar, issue tracker and Gmail. A daily briefing that pulls live data, Jacobson said, "is worth ten generic productivity tools."

3. **Treat knowledge bases as architecture.** This applies to personal and team knowledge alike. In Jacobson's view, improvements to this information scaffolding often compound as much as model improvements, or more.

4. **Give it real work.** Koehl recommended having Cowork run a weekly competitive analysis or look for missed pain points in customer interviews. People who use it only for five-minute chores, Koehl warned, will never feel the step-change in leverage.

**The pitfall.** Jacobson cautioned that "Week one feels magical, week five feels disappointing if you didn't invest in scaffolding." Skills, connectors and structured memory together are what Jacobson said turn Cowork from a chatbot into a thinking partner.